The authorization code in Linked billing (Claude Platform OAuth, beta) is the value that `auth.claude.com` returns to your redirect URI once a customer approves. It expires after 5 minutes, so your back end should exchange it at once. Three things travel with it in the exchange: the PKCE code verifier, which is the random secret proving that your back end started the approval; the redirect URI that you used in the pushed authorization request; and a client assertion.